# How to Deliver an Excel File from a Headless Run with xlsx-author

These steps follow the `xlsx-author` skill in the earnings-reviewer plugin of Anthropic's financial-services repository on GitHub.

**Step 1: Confirm the situation.** The skill applies to headless runs, meaning managed-agent (CMA) mode, where the workbook must be delivered as a file artifact and not by editing a live workbook through the `mcp__office__excel_*` tools.

**Step 2: Start a new workbook.** Each file holds one model. Adding to an existing workbook is ruled out unless that has been explicitly requested.

**Step 3: Write a short Python script with `openpyxl`.** The skill's example opens by creating the workbook, naming the active sheet "Inputs", and colouring a hardcoded input blue:

```python
from openpyxl import Workbook
from openpyxl.styles import Font, PatternFill

wb = Workbook()
ws = wb.active; ws.title = "Inputs"
ws["B2"] = "Revenue"; ws["C2"] = 1_250_000_000
ws["C2"].font = Font(color="0000FF")           # blue = hardcoded input
```

It then adds a calculation sheet, enters a formula as a string, and saves:

```python
calc = wb.create_sheet("DCF")
calc["C5"] = "=Inputs!C2*(1+Inputs!C3)"        # black = formula
wb.save("./out/model.xlsx")
```

**Step 4: Run the script with Bash.**

**Step 5: Meet the output contract.** The file belongs at `./out/<name>.xlsx`, as `./out/model.xlsx` does above, and the `./out/` folder has to be created if it is missing.

**Step 6: Report the path.** Claude's final message should include the relative path to the workbook. The orchestration layer uses it to collect the file.